**Invite link toggle on non-SSO Claude Enterprise plans**

The Invite link toggle turns on link-based joining, which is disabled by default on Claude Enterprise plans without SSO. Admins reach it by opening Organization settings > Members, clicking "Add member," and going to the "By invite link" tab. Owners and Primary Owners have an additional place to enable invite links: Organization settings > Organization and access. SSO organizations cannot use invite links.